Community Funding NZ requires no login and costs nothing. The plugin, made by All Too Human and listed in the Claude marketplace, lets an AI search a free database of more than 380 New Zealand community grant funders in order to find funders and draft applications.